**Recall dropped after entity resolution: what to change**

A lower recall score after merging name variants can look like a fault in the resolver, yet the cause may lie in the scorer. In the Claude Cookbook's knowledge graph guide, an extracted name can match the gold labels, then be rewritten to a longer canonical form, for example "Neil Alden Armstrong", that the scorer has no mapping for. The hit is lost in scoring even though the resolver did nothing wrong. Each time an unrecognized canonical form turns up, add it to the file that normalizes variants to gold names, `alias_map.json`.